At a ticketing company, the support team's order-lookup tool suddenly fails on every request routed to one cluster. Minutes earlier, an Owner had tidied up the **Certificates** list of the company's MCP tunnel in Claude Enterprise and revoked an entry that looked old.

The symptom matches what revocation does. Once a tunnel's certificate authority (CA) is revoked, any install that still uses it fails requests immediately. The failures last until one of two things happens: an Owner adds that CA to the tunnel again, or the team replaces it with a new CA.

For a replacement after revocation, the team follows the procedure for what it supplied at deployment and skips the step that revokes the old CA. In a planned replacement, revoking is held back until the installs serve the new certificate and a tool call through the tunnel succeeds.